Letting small teams match the productivity of much larger organizations with Claude Code, and so changing how software gets built in Japan, was the vision described in Anthropic's customer story. Toward it, the company was extending AI-powered development tools to its clients and passing AI-driven development know-how and deployment strategies to other Japanese companies. That company was Classmethod, the cloud integrator.